The pagination pattern in the mcp-builder skill's Node/TypeScript MCP Server Implementation Guide (SDK v2) applies to list and search tools. Such tools accept `limit` and `offset` arguments and report where the next page starts. The page object contains `total`, `count`, `offset`, the items (here `users`), `has_more`, and a `next_offset` that appears only when more results remain.

```typescript
const page = {
  total: data.total,
  count: users.length,
  offset,
  users,
  has_more: hasMore,
  ...(hasMore ? { next_offset: nextOffset } : {})
};
```